**Q: Who tells the FDA about serious adverse events in Anthropic's clinical trial protocol skill, and how fast?**

The sponsor does, according to the skill, through IND Safety Reports for drugs (21 CFR 312.32) or IDE reports for devices (21 CFR 812.150). For fatal or life-threatening serious adverse events (SAEs) that are unexpected and related, the initial report is due in 7 calendar days and the follow-up in 15 days. Other unexpected related SAEs are due in 15 calendar days. The IND/IDE annual report carries a summary of SAEs.

An event that is serious, unexpected and related is a Suspected Unexpected Serious Adverse Reaction (SUSAR). The sponsor gives SUSARs expedited reporting to the FDA, and investigators at all sites are notified.